**How MCP TypeScript SDK v2 handles a throwing tool handler**

v2 of the MCP TypeScript SDK (`@modelcontextprotocol/server`) converts anything a tool handler throws into a tool result marked `isError: true`. The text of that result is the error's `message`. Because of this conversion, tool handlers can let upstream API errors propagate, including the `ApiError` that the API helper in the mcp-builder skill's v2 guide raises on a failed HTTP response:

```typescript
if (!response.ok) throw new ApiError(response.status);
```